# Review Comments on a Draft Claude Enterprise Rollout Plan

A project lead circulated a draft plan. The comments compare it with the recommendations in Anthropic's Claude Enterprise administrator guide.

> *Draft: "One champion will cover the whole company."*

Champions, the eager early adopters who drive uptake, should number 2–3 per department or team. Each needs early access, advanced training, talking points and demo guidance. Add a Slack channel or Teams group for peer support and a way to recognize their contributions.

> *Draft: "We will send one email on launch day."*

Plan multiple channels and stages. Benefits and use cases go out 2 weeks ahead. Launch day carries an executive announcement, a getting started guide and a training schedule. Week 1 brings tips, tricks and pilot-user success stories, followed by weekly tips, monthly newsletters and quarterly business reviews.

> *Draft: "Success means people log in."*

State numbers and measurement methods. The suggested activity targets are weekly active users at 70% of licensed seats (Admin Dashboard), 25+ messages per user per week (Usage Analytics), and Projects and Artifacts adopted by 40% of active users (Feature Analytics).

> *Draft: "Impact will be obvious."*

Measure it. The suggested impact targets are 3+ hours saved per user per week (user survey), satisfaction of 4.0+ out of 5.0 (quarterly survey), and 5+ tasks augmented by Claude per week (user self-report).

> *Draft: "Our LMS is out of scope."*

Since the company already runs a learning management system, Claude training can become trackable courses there. That shows enablement coverage and lets completion be tied to access or feature rollout milestones.